Hoping to compare a Claude Messages API request with one sent much earlier, or to pinpoint a single edit far down an enormous message history, runs into two limits. The record looked up by `previous_message_id` is kept only briefly, which is why the compared requests should be close together in time. A lone change beyond the comparison horizon might come back as `unavailable` with no exact position. Both limits apply to cache diagnostics.